**Which Claude Code surfaces fall outside a gateway deployment**

An organization that routes Claude Code through an LLM gateway, its own proxy in front of the model provider, can connect the CLI, VS Code extension, desktop app, GitHub Actions and Agent SDK to it. Two cloud surfaces sit outside such a deployment: cloud sessions and Claude Tag. If the organization wants cloud sessions disabled, the place to do that is Admin console controls.